**Checking an archive name to decide whether to upgrade**

Find the archive that your self-hosted Claude Managed Agents deployment came from and look at the number in its file name. That number is your installed release. If it is lower than 0.20.0, an upgrade is due. However far back the number goes, you can skip the versions that came out in between and move straight to release 0.20.0.